**Recognizing an unreadable credential store**

Claude Code can be unable to read its credential store at the point when a Model Context Protocol (MCP) server, a source of external tools for an agent, issues an authorization challenge. To identify this problem in the Claude Agent SDK, read the beginning of the `error` text for that server. It opens with either `A request to MCP server` or `Couldn't read the stored credentials`. The text is found in the server's `McpServerStatus` entry, and the accompanying status is `failed`.